**Was there a Spotify talk at Code with Claude? I'm trying to find out who gave it and what it was about.**

Yes. Niklas Gustavsson, Chief Architect & VP of Engineering at Spotify, gave a session at Code with Claude in London. Its title was "Coding is no longer the constraint: scaling DevEx to teams and agents at Spotify," where DevEx is short for developer experience. The session covered Spotify's bets on developer experience for agents. It also told how Spotify built Honk, a background coding agent running on the Agent SDK, and connected it to the company's Fleetshift migration platform and Backstage software catalog. A recording of the session is offered on its page at claude.com.